Researchers in a bioinformatics lab open three new pull requests in their pipeline repository, and Claude touches none of them. Older pull requests have gone idle too, while the lab's other repositories are getting fixes as usual.

That pattern fits PR Steward, the Claude feature that pushes fixes to pull requests, reaching the pipeline repository's monthly spend limit. At that limit, PR Steward doesn't start on more pull requests in the repository.

The lab's administrator can raise the limit in the repository's **Edit** dialog on the **Claude Ship** page, or wait until the month's spend resets. After either, a paused PR Steward picks up again at the next push or comment. In a self-hosted environment, PR Steward stops at this limit instead of pausing, so a person with write access must start it again. One exception applies: work that promotional credits cover continues past the repository's monthly spend limit.